**Why a stacked Claude Code skill turns into plain argument text**

A slash command placed after another skill at the Claude Code terminal prompt sometimes ends up as argument text for the earlier skills and doesn't load. Two kinds of skill cause this. One kind runs in a forked subagent; the other takes arguments that can themselves begin with a command. Reaching either kind ends skill stacking, and every skill expanded before it receives that token plus the remainder of the message. The bundled `/code-review` is an example of the forked type, and `/loop` is an example of the second.